**Our KMS key went unavailable and we stopped receiving *storage* events too. Those have nothing to do with the key, right? All it encrypts on that endpoint is the description and name.**

That's enough to cause it. In organization webhooks, a beta feature of the Claude API, an endpoint depends on your default workspace's customer-managed encryption key as soon as the key encrypts any one of its values: `name`, `description`, or the signing secret. While Anthropic can't use the key, deliveries to a dependent endpoint fail for every event type, customer-owned storage events included. What the event is about makes no difference. Anthropic drops those events without sending them later, so catch up on missed events once the key works again.